To shorten its history, a playlist-curation agent written in TypeScript stops its tool loop, builds a summary request by hand, splices the result in and restarts. The developer would like to delete that code.

The loop is the Anthropic SDK tool runner, and it can perform on-demand compaction (a Claude API beta that replaces a conversation with a summary block) on its own. On a supported model such as `claude-sonnet-5-6`, one call does it:

```typescript
runner.compactBeforeNextTurn();
```

The runner waits until the current turn and its tool calls complete, sends the compaction request, and replaces its history with the returned message. It doesn't add the beta, so it must be created with `compact-2026-09-04`.

Java and PHP use the same method name. Python has `compact_before_next_turn()`, Ruby `compact_before_next_turn`, and C# and Go `CompactBeforeNextTurn()`.